Hana builds a Go moderation dashboard for an online forum. When a Claude response ends unexpectedly, her code searches the returned text for telltale phrases to guess what happened, and the guesses are often wrong.

She can read a field instead of matching strings. Version 1.29.0 of the Anthropic Go SDK (anthropic-sdk-go), released on 2026-04-01, added structured `stop_details` to message responses. After upgrading to 1.29.0 or later, her dashboard can inspect `stop_details` on the message response and drop the phrase matching.

One later change matters if she uses the SDK's beta types. Version 2.27.0 (2026-12-22) made `stop_details` a union in those types, meaning that it can hold different kinds of value. On that version she has to check its type before reading a refusal's fields.